`is not available for this session` appears in a 400 error when you create a Claude Managed Agents session (beta, header `managed-agents-2026-04-01`) with async tools. It means that Anthropic doesn't offer async tools to the caller or for the session's configuration, or has stopped offering them. Omit `async_tools`, or contact support. If Anthropic stops offering async tools for new sessions, existing sessions keep them.